**Do I have to reconnect my website to Rampify every time I open a new chat with Claude, and what does Claude get out of the connection?**

According to Rampify's listing in the Claude marketplace, you connect your site once. After that, the listing says Claude can do three things with it. It can see how the site shows up in Google and in AI answers, it can plan what to write or fix, and it can measure what changed afterward. Rampify is an SEO and AI search visibility plugin, so that connection is what lets Claude work from data about your own site when it plans content and fixes.